Before a Ralph loop, a cycle that keeps returning one prompt to Claude, can start in Claude Code, it has to be initialized with the user's prompt and options. That job goes to the shell script `setup-ralph-loop.sh`, which receives the user's arguments through `$ARGUMENTS`. The call is written in a code block whose opening fence is followed by `!`:

````markdown
```!
"${CLAUDE_PLUGIN_ROOT}/scripts/setup-ralph-loop.sh" $ARGUMENTS
```
````

This block sits in the body of the Ralph Loop plugin's `/ralph-loop` command.